Consider two messages sent to an application on Claude Opus 5. A pharmacist asks about a children's product for work, and a father says outright that the medicine is for his daughter. Only the father's message brings the label-based child-dosing rules into effect, because they require an explicit statement that a child will take the medicine and they exclude healthcare professionals asking for work. This scope is written into the medication dosing block (`<medical_guidance>` system prompt text) for the nine-model group containing Claude Opus 5 and Claude Sonnet 5, and into those for Claude Haiku 5.5, Claude Sonnet 5.6 and Claude Sonnet 4.6.